The working Web command channel example in the Zoom plugin of Anthropic's knowledge-work-plugins repository sets up custom messaging for the Zoom Video SDK in a fixed order. It imports the SDK, creates a client, initializes it, joins the session, gets the command client and then registers two listeners. Condensed, with the handler bodies left out:

```javascript
import ZoomVideo from '@zoom/videosdk';

const client = ZoomVideo.createClient();
await client.init('en-US', 'Global', { patchJsMedia: true });
await client.join(topic, jwt, userName);
const cmdClient = client.getCommandClient();
client.on('command-channel-status', (status) => { /* ... */ });
client.on('command-channel-message', (payload) => { /* ... */ });
```